**Q: Two variants that should differ a lot in price look oddly close in my Claude API eval. The cost column sums every API call made for the row, grading included. Related?**

Quite possibly. When an LLM judge (a model that scores the outputs) is billed into the same column as the variant, its spend can dampen or hide the difference you are trying to measure. Split it out. Record which model did the judging in `judge_model` and its token counts in `judge_usage`, as separate fields on the row. The variant's own cost then comes only from its recorded tokens and the model that row actually used, and the grading cost remains visible on its own.